Users of a travel-research assistant watch a spinner for minutes while it searches fares, and some assume the app has frozen. Often nothing appears even before the first search begins.

Part of this can come from the model. Claude Fable 5.2 sometimes writes little user-facing text during long runs of tool calls, and it might make its first tool call without announcing what it's about to do.

Before rewriting any prompt, the developer should check whether the client actually receives the model's updates. Claude Fable 5.2 returns between-tool updates as `thinking` blocks, and their text is empty at the default `thinking.display` of `"omitted"`, so they may never reach the screen.

How much further effort this deserves depends on the product. Frequent updates matter most in interactive settings, and a traveler waiting at a chat window is in one.